A wrapper script for a moving-company quote assistant tries to neutralize whatever key a teammate's shell might hold, so that Anthropic's `ant` CLI falls back to each person's browser login:

```sh
ANTHROPIC_API_KEY="" ant models list
```

The fallback never happens. An empty `ANTHROPIC_API_KEY` still wins its slot in the credential precedence order, and `ant` authenticates with an empty key instead of moving on to the login profile that `ant auth login` saved. The variable has to be unset, not blanked. The same remedy applies to a stale `ANTHROPIC_AUTH_TOKEN`, which also overrides profiles.

For a wrapper that shouldn't alter the caller's shell, remove both for the one command:

```sh
env -u ANTHROPIC_API_KEY -u ANTHROPIC_AUTH_TOKEN ant models list
```

Running `ant auth status` behind the same `env -u` prefix shows which source wins once the variables are gone.